**I added a label to the blocklist, but Claude still reads a labeled file. What should our Microsoft 365 admin check?**

With sensitivity label blocking (beta, Enterprise plans), Claude's Microsoft 365 connector can only block a label that Microsoft reports. For files, turn on co-authoring for files with sensitivity labels and PDF support, plus video support if you label videos. Otherwise SharePoint may report no label, and Claude can read the file. For email, include emails in the Purview scope of each label you want blocked on email. Multi-Geo tenants need this command run in each geo location:

```
Set-SPOTenant -EnableAIPIntegration $true
```